# Decision guide: delete `type` or keep it when upgrading Claude API SDKs to 2026-10-21

The C#, Go, Java, PHP, and Ruby SDKs for Claude API version `2026-10-21` replace single-member enums on required fields with constants. Nearly all are the `type` of a Managed Agents beta class, and the JSON does not change. Three questions settle each occurrence in request-building code.

**Is the field optional?** Keep it, because its enum survives. Examples are the `type` of Java's `BetaManagedAgentsBashToolConfigParams`, PHP's `Anthropic\Beta\Environments\BetaPackages`, and Ruby's `Anthropic::Beta::BetaManagedAgentsGlobToolConfigParams`.

**Is it set on an SDK object in Java or PHP?** Delete it.

- In Java SDK v3, the builder fills in a `JsonValue`, so `.type(BetaManagedAgentsTextBlock.Type.TEXT)` goes and `BetaManagedAgentsTextBlock.builder().text("Hello Claude!").build()` remains. This applies under `com.anthropic.models.beta`, in `agents`, `deploymentruns`, `deployments`, `dreams`, `environments`, `memorystores`, `sessions`, `userprofiles`, and `vaults`.
- A Java class with one required field left can use the new factory, as in `BetaManagedAgentsTextBlock.of("Hello Claude!")`. With none left, `of(type)` and union overloads such as `ofAlwaysAllow(type)` are gone, so write `BetaManagedAgentsAlwaysAllowPolicy.builder().build()`.
- In PHP, write `ManagedAgentsTextBlock::with(text: 'Hello Claude!')`. The property defaults to its one string value. A named `type:` raises "Unknown named parameter", and positional arguments after the old slot shift up by one.

**Is it set on a Ruby SDK v2 model instance?** Either choice works. Under the Sorbet type checker, the field is a `Symbol` and the `Type::OrSymbol` and `Type::TaggedSymbol` aliases are removed, so `.new(type: "text")` fails to type-check. Drop the keyword or use `:text`. RBS signatures lose the `type_` alias and use the literal `:text`.

PHP arrays and Ruby hashes always keep `type`.